Priya maintains an internal tool server that she built by following beginner tutorials on the Model Context Protocol (MCP). The basics work, but she has been picking up the harder material from scattered forum posts and wants one ordered path through it.

Claude Academy has a course that fits this stage: "Model Context Protocol: Advanced Topics". It contains 11 lessons arranged in three parts. The first part, "Core MCP features", deals with sampling, notifications and roots. The second, "Transports and communication", turns to JSON message types and the STDIO and StreamableHTTP transports. The third, "Assessment and next steps", holds a quiz and a completion badge.

To follow the intended order, Priya opens the course in Claude Academy, begins with the lesson titled "Sampling", and moves through the three parts in sequence.